A security reviewer reads a sandbox policy that names a single program and concludes that only that program can reach Anthropic's API. Then the log shows the agent's own `curl` being allowed to connect.

The policy belongs to the NVIDIA OpenShell demo for Claude Managed Agents in anthropics/claude-quickstarts. Its `binaries` list matches the program that opens a connection or any of its parent processes. The worker, `ant beta:worker run`, starts the agent's shell, so listing `/usr/local/bin/ant` does not separate worker from agent. The shell can reach the same six routes on `api.anthropic.com` that the worker can.

What limits the agent is the route list, so that list is what she should examine. The demo shows it with this command:

```sh
curl -sS https://api.anthropic.com/v1/models
```

The host is allowed, but `/v1/models` is not among the six routes, and OpenShell answers with a 403.